Brian Ong edited two files by hand, opened a fresh Claude Code session, and typed `/ship`, the command that opens a pull request. Reviewers now see the title `Update greet.py and 1 more`, which tells them nothing about his intent.

That line is a fallback. `/ship` uses it for the pull request title or the commit message when Claude can't write one from the session's conversation, and a session where the change was never discussed is a typical case.

For the pull request that exists, Brian edits the title and description on his code host. Next time he has two options. He can run `/ship` in the session where he made the change, or he can commit the work himself first, on a branch other than the default branch.